**Q: MCP tool results are text only, right? One of my MCP tools produces charts and I'd like to get them through the Go SDK.**

That belief is out of date. The Anthropic Go SDK added images in MCP (Model Context Protocol) tool results in version 2.25.0, released 2026-12-18. To use them, send the beta header value `mcp-client-2026-11-21` in place of earlier MCP beta headers.

Review your result-handling code when you upgrade. In the beta types, the items of `mcp_tool_result` content became either text blocks or image blocks. Code that assumes every item is text needs to check each item's type before reading it, since an item may now be an image such as one of your charts.